# Briefing: Jira Cloud attachments with curl

**Subject.** Uploading and retrieving files through the Jira Cloud REST API, as described by the jira-api skill's reference in Anthropic's claude-tag-plugins repository.

**Upload request.** Files go to `POST /rest/api/3/issue/{keyOrId}/attachments` with `Content-Type: multipart/form-data`, and the form field is named `file`. The header `X-Atlassian-Token: no-check` is required; it disables the XSRF check.

```
curl -F "file=@-;filename=screenshot.png;type=image/png" -H "X-Atlassian-Token: no-check" URL < path.png
```

**The filename hazard.** In that command the bytes arrive on stdin, and the name after `filename=` is a plain one typed by hand. The reference says never to write `file=@NAME` and never to put the file's original name in `filename=`. Its reason is that curl reads `,`, `;` and `"` in a name as more files and options. The `type` goes alongside the name, with `application/octet-stream` as the choice when the type is uncertain.

**Files named by someone else.** For these, the reference says to get the path into the shell variable `$f` and redirect with `< "$f"`. It points to `find DIR -type f` for obtaining the path, a command that skips symlinks.

**Retrieval and housekeeping.**

| Endpoint | Purpose |
|---|---|
| `GET /rest/api/3/attachment/content/{id}` | Raw bytes; answers with a 303 redirect, so curl needs `-L` |
| `GET /rest/api/3/attachment/{id}` | Metadata |
| `DELETE /rest/api/3/attachment/{id}` | Delete the attachment |
| `GET /rest/api/3/attachment/thumbnail/{id}` | Thumbnail, for images only |
| `GET /rest/api/3/attachment/meta` | Global attachment settings: max size and whether attachments are enabled |